**Q: Is there a Claude Code hook that runs after all the tool calls in a round finish? And what matcher do I give it?**

`PostToolBatch` is that event, and you give it no matcher because it doesn't have one. Claude Code runs it once, after every tool call in a batch has resolved and before it sends the next request to the model.

This sets it apart from events like `PreToolUse` and `PostToolUseFailure`, which match on tool name. If your handler should act only when certain tools ran, do the filtering in the handler: the hook's input includes a `tool_calls` array that describes every call in the batch, each with its `tool_name`.